**Cache reuse in the four-breakpoint Claude prompt caching pattern**

The four-breakpoint pattern in the Claude Messages API uses `cache_control` to cache tools, system instructions, RAG (retrieved knowledge base) documents and conversation history, in that order. How much it reuses depends on what changes between requests:

| Change | Segments reused |
|---|---|
| New turn appended, earlier content unchanged | All four |
| Conversation changed; tools, instructions and documents the same | First three |
| RAG documents updated; tools and instructions the same | First two |